Before restoring the database behind its forecast-summary agents, a surf report service needs everything that launches new work to stay quiet. Its deployment is managed by Argo CD.

For a self-hosted Claude Managed Agents server, begin with that tool: turn off its automated sync, or it can undo your changes and restart what you stop. Sync stays off until everything runs again and the tool's source matches what you deployed.

Then stop three things ahead of the restore: your own workers, the applications that call the server, and whatever starts sandboxes. The last one depends on the platform. With Docker Compose, it's the `sandbox` service. With Kubernetes, scale each `cma-dispatcher` Deployment to 0. Scaling down leaves existing pods running, so the surf team also has to stop each sandbox that it suspects.